Guardrails are one kind of system prompt addition suggested in the Chief of Staff breakout of Anthropic's agent-sdk-workshop, where an agent drafts communications for a startup CEO. The sample rule for the prompt in `config.py` is: "Never draft an email to a board member directly — all board comms go through the GC's assistant. If asked to email the board, draft it but flag the routing." The rule includes its own exception, since a request to email the board still produces a draft.